An internal communications manager is planning a Slack rollout and has two requests for IT. She wants the assistant to appear as "Sunny" with the company mascot as its picture, and the infrastructure team would like it to run through a third-party deployment.

Claude Tag supports neither. The Claude app's name, @-handle, and avatar in Slack are fixed, and there is no per-workspace rename setting. Her launch announcement and training slides should therefore show the app under its own name and tell staff to @-mention Claude in channels where it has been added.

On deployment, Claude Tag runs on Anthropic's first-party service and isn't available through third-party deployments. The infrastructure team should plan the Slack rollout around Anthropic's own service.